**Q: Claude API work queue stats call: what inputs does it take?**

Only one parameter, plus some optional headers. The beta Get Queue Statistics endpoint in the Claude API is `GET /v1/environments/{environment_id}/work/stats`, and its single path parameter is `environment_id`, a string identifying the environment whose queue you want to inspect.

Three headers are listed as optional:

- `anthropic-version`, a string
- `anthropic-beta`, an array of beta values
- `anthropic-workspace-id`, a string

Anthropic's example requests fill in the first two as `anthropic-version: 2026-10-21` and `anthropic-beta: managed-agents-2026-04-01`. The Claude Platform on AWS example also sends `anthropic-workspace-id`.